Right after a Claude Managed Agents dream (a memory-curation job, research preview on the Claude API) is created, the response shows `status: "pending"`, an `outputs` array with nothing in it, and null for `session_id`, `ended_at`, `archived_at` and `error`. Within `usage`, `input_tokens`, `output_tokens`, `cache_read_input_tokens` and `cache_creation_input_tokens` all read 0. Populated fields include `inputs`, `instructions`, `created_at`, and `model` in object form, such as `{"id": "claude-opus-5-6"}`. This object is the full `dream` resource, marked by `"type": "dream"` and a `drm_` ID prefix.